**Grouping plugin usage by `rbac_group_id`**

`group_by[]=rbac_group_id` on the Claude API's beta endpoint `GET /v1/organizations/analytics/plugins` splits plugin usage by RBAC group. A user is attributed to every group they held at any point during each covered UTC day. Someone in two groups, or someone who changed groups partway through a day, contributes to more than one group's rows. The grouped rows are therefore not an exclusive partition, and adding them up can give a number above the organization-level total.